Every Monday, a volunteer coordinator at a senior meals program opens a new chat with Claude and pastes in the same paragraph explaining what her organization does. She keeps it in a sticky note on her desktop. Claude's memory feature fits here, because it lets Claude keep the organization's context between chats.

She first checks the organization's AI use policy. Claude Academy's nonprofit tutorial, which covers the Team and Enterprise plans, has the "which tools" section of the policy state whether memory is on. Hers says it is, so she switches it on herself under Settings > Memory in the organization's Claude account, not a personal one. Admins who allow memory can copy the tutorial's example and put that path in the policy, so each staff member knows there is a step to take.